**Paying by bank transfer when moving to self-serve Enterprise**

An office manager, Hana, has been told by her accounts department that software subscriptions should be paid by bank transfer. She is about to upgrade the company's Claude Team organization to a self-serve Enterprise plan at claude.ai/upgrade and plans to use the bank account at checkout.

The migration itself won't accept it. Moving from Team to self-serve Enterprise supports only credit card payments. The upgrade flow shows the payment information saved from previous Team plan payments, and Hana can click the pencil icon to change it if a different credit card should be charged.

More options open up once the migration is done. An organization on self-serve Enterprise can then choose a credit card, a debit card, or bank transfer, so Hana can adopt the method her accounts department prefers at that point.